On Tuesday morning Kofi, an operations administrator, finds a changed record in one of his team's systems. Three people and Claude all worked on that file the day before, and nobody remembers who touched what. He starts scrolling through chat history to piece it together.

There is a more direct place to look. Claude Tag's actions are attributable, because Claude acts under its own account in the team's connected tools. The tool's own log therefore shows what Claude did and when. Kofi opens that system's log and looks for entries under the account created for Claude. This holds for tools connected to a private channel too, where only members can have Claude use them and Claude can do only what its account is allowed to do.